With dynamic filtering, the Claude API's web fetch tool (`web_fetch_20260209` or later) lets Claude write and execute code that trims fetched material before it is loaded into context. It addresses how fast full webpages and PDFs consume tokens. Typical uses are extracting certain sections of a long document, handling structured data on a webpage, picking relevant information out of a PDF, and cutting token costs on large documents. It works with Claude 4.6 and later models and Claude Mythos Preview, but not on Azure-hosted Microsoft Foundry deployments.